CursorBench, the internal benchmark of the AI coding agent company Cursor, includes tasks with deliberately thin or misleading prompts. One consists of a pasted stack trace and the single word "fix," leaving the model to infer the intent, find the root cause and validate the change on its own. Another tells the model that the wrong module is broken, testing whether it challenges the user's assumption or follows it into a dead end. Anthropic's July 2026 customer story about Cursor described both tasks.